**Compliance and legal work in Anthropic's guide "The AI investment firm"**

Anthropic's guide "The AI investment firm" places compliance and legal work in the middle office and describes how two groups there work with Claude: compliance teams and legal counsel.

For compliance teams, the guide names five tasks. They work with Claude to prepare alert queues, review expert-call transcripts, answer policy questions, run a first pass on marketing materials, and track regulatory change.

Counsel use Claude on legal documents. According to the guide, they ask it to review trading and deal agreements and side letters. They also ask it to draft answers when the business has questions about fund documents, and those drafts go to counsel for review.

Record-keeping is part of the same picture. The firm captures prompts and responses in its compliance archive, and the guide gives two routes for doing so: the firm's own cloud logging, or Anthropic's Compliance API. The Compliance API route applies on Enterprise plans.

The outcome that the guide states has three parts, which line up with the three topics above. Compliance officers can focus on deciding cases instead of assembling them. Counsel can spend more of their time on negotiation. The firm has a record of its AI use.